**Pull request review: a runbook snippet for a Helm MCP tunnel named `tools-tunnel`**

A teammate submitted these commands to run after moving a Claude Enterprise MCP tunnel behind the company's HTTP forward proxy. The Helm install is named `tools-tunnel`.

```bash
kubectl -n mcp-tunnel delete secret tunnel-setup
kubectl -n mcp-tunnel exec <pod> -c tunnel-client -- \
  /tunnel-client doctor --config /etc/tunnel-client/config.yaml
```

**Comment 1, both commands.** `mcp-tunnel` is the install name that the standard commands assume. Ours is different, so write `tools-tunnel` in its place.

**Comment 2, the config path.** `/etc/tunnel-client/config.yaml` belongs to Docker Compose, where the command runs through `docker compose exec tunnel-client` in the deployment directory. Helm uses `/etc/tunnel-client/config/tunnel-client-config.yaml`.

**Comment 3, timing and coverage.** `doctor` reports how the tunnel client connects to Anthropic, and one pod isn't enough. Wait for the rollout to end, list the gateway pods, confirm that no old pod remains, and run the command on each pod listed.

**Comment 4, the Secret.** Add a note that this deletion only removes the install's stored copy of the setup token. The token stays valid until an Owner revokes it or it expires. The same pull request also removes `certificates.setupTokenSecret` from the chart values. Please restore it: later upgrades and syncs work without the Secret, so the value stays as it is.

Suggested version:

```bash
# Doesn't revoke the token; an Owner must still do that
kubectl -n tools-tunnel delete secret tunnel-setup

# After the rollout ends, confirm that no old pod is listed
kubectl -n tools-tunnel get pods -l app.kubernetes.io/component=gateway

# Repeat for every pod in the list
kubectl -n tools-tunnel exec <pod> -c tunnel-client -- \
  /tunnel-client doctor --config /etc/tunnel-client/config/tunnel-client-config.yaml
```